Rekha has joined a logistics team that runs Claude agents through Bedrock. She is writing a small HTTP client and wants to know which common start all the URLs share and which kinds of objects she can reach.

The beta Bedrock API reference in the Claude Platform docs answers both questions. Every endpoint it lists sits under the path prefix `/anthropic/v1/`, so her client can store that prefix once. The endpoints cover seven kinds of object: agents, sessions, session events, session threads, memory stores, memories and memory versions.

Three top-level paths organize them:

```
/anthropic/v1/agents
/anthropic/v1/sessions
/anthropic/v1/memory_stores
```

Events and threads are nested under a session, while memories and memory versions are nested under a memory store.